**A conversation: federating a service in a language the Anthropic SDKs don't cover**

**Priya:** My service needs the Claude API, but its language has no SDK support. Is Workload Identity Federation off the table?

**Tomás:** No. Federation swaps a JWT signed by our identity provider for a short-lived Anthropic token, and that swap is an HTTP request. You can make it yourself. The same request is useful for debugging.

**Priya:** Where does it go?

**Tomás:** You post the JWT to `POST /v1/oauth/token` using the `jwt-bearer` grant from RFC 7523. Anthropic checks the JWT against the issuer's JWKS, meaning its public signing keys, and against the match conditions of the federation rule. The rule is what maps a matching JWT to a service account.

**Priya:** Does Anthropic work out the rule from my JWT?

**Tomás:** It doesn't search for one. Every exchange request carries the rule ID, which starts with `fdrl_`, the service account ID, which starts with `svac_`, and our organization ID. When the rule covers more than one workspace, you send the workspace ID too, or the exchange fails.

**Priya:** And the reply?

**Tomás:** It follows RFC 6749 §5.1. You get a short-lived `sk-ant-oat01-...` access token that acts on behalf of the rule's target service account.

**Priya:** What would an SDK have done for me?

**Tomás:** The whole loop. With the SDK, application code builds the client with no API key and calls the API as usual. The SDK attaches the token to every request and reruns the exchange before the token expires. Your code takes over both of those jobs.